**Q: I'm building an app that runs inside Zoom meetings, and our users love breakout rooms. Does any Claude plugin have guidance on handling them?**

Yes. The Zoom plugin, a partner-built Claude plugin in the `anthropics/knowledge-work-plugins` GitHub repository, includes an example guide titled "Breakout Room Integration" in its `zoom-apps-sdk` skill. The file is at `partner-built/zoom-plugin/skills/zoom-apps-sdk/examples/breakout-rooms.md`.

The guide covers three jobs: detecting breakout rooms, tracking room changes as a user moves around, and syncing state across rooms. Its frontend examples use the Zoom Apps SDK, and it also points to Zoom's own breakout rooms documentation at https://developers.zoom.us/docs/zoom-apps/guides/breakout-rooms/. The plugin as a whole is meant for planning, building and debugging Zoom integrations.